A data analyst installed a few add-ons from the anthropics/claude-code-playground repository, then had Claude Code update the column names in her cleaning scripts. When Claude finished, a new line had appeared just above where she types, and she wondered what it was telling her.

```text
▶ Replay: 5 edits (press r)  [ Replay ]
```

That line comes from Replay Theater, a Claude Code mod for stepping through the file edits of the last turn. When a turn with file edits ends, the mod shows this one-line hint above the prompt, with the number of edits it recorded and a Replay button. Here Claude made 5 edits. She can open the replay by typing `/replay`, or by focusing the band with `ctrl+x` then `Tab` and pressing `r`. The band above the prompt is shared, so if another mod also draws there, only one of them shows.